The upload size limit for a custom Agent Skill on Claude Platform requires the total to be under 30 MB. The measurement is taken on uncompressed content. It covers the upload as a whole, meaning the `SKILL.md` file together with all supporting scripts and resources, whether they are sent as a zip archive or as individual file objects.